Couples using a wedding-planning chat can press a button that deletes an old message from the thread. The developer notices that cached reads fall after each deletion, although the model, instructions and tools are the same as before.

To confirm the link, turn on cache diagnostics in the Claude API: include a `diagnostics` object on every request, with `previous_message_id` set to the prior response's `id` (`null` on the first turn). The API compares the two requests and names the first point of divergence. After a deletion, `cache_miss_reason.type` is `messages_changed`. That type has a precise meaning: the model, system prompt and tools all match the previous request, but an earlier entry in `messages` was altered, reordered or removed rather than the list being appended to. To keep the prefix stable, hide the message in the interface and send the history append-only.